**A Claude plugin that loads but is blocked from the directory**

A Claude plugin can load without trouble and still be stopped by validation when it's submitted to Anthropic's directory. One cause is that the plugin has no license, which loading doesn't need but a directory listing does. Supplying it in one place is enough to clear this check. The two accepted forms are an entry such as `"license": "MIT"` in the manifest `plugin.json`, or a file named `LICENSE` in the plugin folder.